**Claude Platform on AWS is AWS, so Claude Opus 4.7 needs the `anthropic.` prefix there like on Bedrock, correct?**

No. Claude Platform on AWS uses the plain ID, `claude-opus-4-7`, with nothing in front of it. The prefixed forms belong to Amazon Bedrock, which is a separate platform listing.

The unprefixed `claude-opus-4-7` selects Claude Opus 4.7 on five platforms:

- the Claude API
- Microsoft Foundry
- Claude Platform on AWS
- Claude Models on Google Cloud (Google managed)
- Claude Models on Google Cloud (Anthropic managed)

If your configuration chooses the ID by cloud vendor, change it to choose by platform. "AWS" alone is ambiguous, because Claude Platform on AWS takes `claude-opus-4-7` while Amazon Bedrock takes `anthropic.claude-opus-4-7` and Amazon Bedrock (bedrock-runtime) takes `global.anthropic.claude-opus-4-7`.